A logistics company lets Claude query its private shipment tracker through an MCP tunnel in Claude Enterprise. The tracker's developer opens the tunnel's page, sees three entries under **Certificates**, and cannot tell which one the cluster in the warehouse data center relies on. Guessing from the order of the list has not settled it.

Printing the install's certificate authority (CA) fingerprint answers the question. The fingerprint is a SHA-256 value of 64 hexadecimal characters, and it shows which CA under **Certificates** on the tunnel's page belongs to that install of the tunnel stack. The developer prints it on the install with `openssl x509 -noout -fingerprint -sha256`, using the variant for Helm, Docker Compose or a self-supplied server certificate, and finds the matching entry. On a tunnel release before 3.0.0, the Anthropic account team supplies the fingerprint instead.